**A skill file from our MCP server failed its hash check, probably because we just redeployed. It's our own server, so can the host load the file anyway?**

No. The MCP Skills extension (`io.modelcontextprotocol/skills`) says hosts MUST NOT use skill content that fails verification. If the cause is stale metadata, the host recovers by refreshing the skill entry, which holds the frontmatter and file manifest, with `skills/get`:

```json
{
  "jsonrpc": "2.0",
  "id": 2,
  "method": "skills/get",
  "params": {
    "uri": "skill://code-review/SKILL.md"
  }
}
```

This request uses protocol revision `2026-07-28` or later and omits `_meta` for brevity. When the refreshed manifest shows a changed, added or removed file, any persisted user approval is revoked, and the host has to obtain approval again before loading or executing.